**Asking a follow-up question in the same session (Python)**

An agent in Claude Managed Agents (beta) has finished its turn, and you want it to look at something else. No separate "continue" event is needed; reuse the event that started the work:

```python
client.beta.sessions.events.send(
    session.id,
    events=[{
        "type": "user.message",
        "content": [{
            "type": "text",
            "text": "Analyze the performance of the sort function in utils.py",
        }],
    }],
)
```

Check why the session stopped before relying on this. If the `session.status_idle` event showed `budget_reached`, sent events can't lift the pause, and that includes `user.message`.